While preparing a model recommendation for a ticketing company's internal coding assistant, an analyst notices two counts in Anthropic's SWE-bench Pro measurements for Claude Platform: 482 problems and 478. He suspects a typo.

Both numbers are right. SWE-bench Pro is a software engineering benchmark, and Anthropic's subset has 482 problems. The Claude Opus 5.5 and Claude Sonnet 5.5 runs used a version whose grading containers can reach only internal package mirrors. That version drops one problem whose test needs a live website, and the reference solution fails there on three more. Four problems out leaves 478.

Claude Opus 5.5 and Claude Sonnet 5.5 comparisons therefore count 478 problems, as do the Claude Fable 5.1 and Claude Sonnet 5 figures set beside them. He should label those figures with 478. Comparisons with Claude Fable 5.2 use a smaller set of 463.